Anthropic's Base44 case study describes two gaps that the app-building platform needed an AI to bridge. The first was intent: most app-building tools required users to think like developers, although people describe what they want to accomplish and not how to architect it. The second was design: traditional approaches produced interfaces that looked raw and unfinished, so teams still needed developers or designers to turn prototypes into production-ready applications.